Putting chat and Claude Cowork into a single conversation is the purpose of a change Anthropic released for organizations on the Claude Team plan. According to Anthropic's claude.com changelog, this combined experience reached general availability for Team accounts. Its name is Unified Claude, and for a Team organization that uses it, chatting with Claude and working through Cowork take place in one conversation.